**Q: My MCP client read one protocol version from a server's Server Card and got another from `server/discover`. I assumed the published card wins. Right?**

It's the other way around. SEP-2127, the Model Context Protocol proposal created on 2026-01-21, says that when the two disagree, clients SHOULD prefer the live `server/discover` values. A Server Card is static metadata read before connecting, whereas the `server/discover` RPC answers in-protocol once an endpoint is known and reachable. The mechanisms overlap in identity, endpoint and protocol-version metadata, and they SHOULD remain aligned, so a mismatch like yours departs from what the proposal recommends. SEP-2127 is a Final, historical record, and the current MCP specification and its changelog are authoritative.